The "Published key fingerprints" table in Anthropic's documentation lists the fingerprint of every key that signs checkpoints for the Access Transparency log, a beta feature read through the Compliance API. A checkpoint is a signed statement committing to all log entries so far. Because the table sits outside the API, the path that serves API responses cannot alter it. A verifier compares a locally held key against it, whether that key came from an earlier `GET /v1/compliance/transparency_log/keys` response or was pinned by tooling.